# Guided summarization with Claude

Guided summarization is a prompting technique from the Claude Cookbook guide "Summarization with Claude" (August 2024). The prompt spells out a framework, and Claude is expected to abide by it when summarizing. Everything is done through the wording of the prompt. Changing its details can make a summary longer or shorter, raise or lower the amount of technical terminology, or move it between a high-level overview and a low-level account.

For legal documents, the guide's Python function `guided_legal_summary` sends this framework to `claude-sonnet-5-5`:

```python
prompt = f"""Summarize the following legal document. Focus on these key aspects:
1. Parties involved
2. Main subject matter
3. Key terms and conditions
4. Important dates or deadlines
5. Any unusual or notable clauses
Provide the summary in bullet points under each category. Wrap your entire summary in <summary></summary> tags.
Document text:
{text}
"""
```

Run on an office sublease agreement, the function returned five headed groups of bullets. The dates group listed a commencement date of April 1, 2006, and the notable clauses group listed holdover rent at twice the monthly rate and a waiver of jury trial. Output organized this way makes the most relevant sections of a legal document easier to pick out, and it helps a reader understand what specific line items and important clauses imply.

The five categories are general enough that the prompt could be given any type of document. A narrower variant, domain-specific guided summarization, tailors the framework to one document type, such as a sublease agreement, so that Claude concentrates on the legal terms and concepts that matter for that type. It is most relevant when a team has a specific use case and knows explicitly which values it wants to extract.